Five outside services come preconfigured for users of Anthropic's claude-for-legal IP Counsel Plugin (`ip-legal`). For prior art, claim analysis, SEP technical standards and searches of patent and non-patent literature, the connector is Solve Intelligence. For PACER dockets, U.S. court opinions and verifying citations, it is CourtListener. Researching primary law by concept or wording, checking citation treatment and verifying quoted language go through Descrybe. Messages are searched in Slack and documents are fetched from Google Drive. All five are configured in the plugin's `.mcp.json`.